Olumide built a minimal image and set only a numeric user ID for it. When he runs the `doctor` command in the new pod, its login check fails.

His pod runs the self-hosted Agent Proxy (public beta), which Claude Code runners register through. The proxy's container image needs an account entry for the proxy's user ID. A bare number isn't enough: without a user in the image for that ID, the proxy's `doctor` command fails its login check.

The fix is to create the account while building the image. Anthropic's example Dockerfile adds a user named `agent-proxy` with ID 10001 and a group of its own, then switches to it:

```dockerfile
RUN useradd --uid 10001 --user-group --create-home --home-dir /var/lib/agent-proxy agent-proxy
USER 10001:10001
```

After rebuilding, Olumide runs the pod under the same user ID that the image defines.